**`client.beta.sessions.threads.list` and `parent_thread_id`**

`client.beta.sessions.threads.list` returns the threads of a Managed Agents session (beta API, Python SDK). The `parent_thread_id` field tells the roles apart. The primary thread has `parent_thread_id` equal to None and is the orchestrator in a multiagent session; threads that have a parent are the workers it delegated to. A session run by a solo agent has no child threads, so its worker list comes back empty.

```python
threads = list(client.beta.sessions.threads.list(session_id, betas=BETAS))
primary = next(t for t in threads if t.parent_thread_id is None)
workers = [t for t in threads if t.parent_thread_id is not None]
```